During code review, Ingrid notices that her team's MCP client takes the code that comes back after a user approves access and trades it for a token immediately. Nothing checks which login service actually sent it.

The MCP authorization flow (specification version 2026-07-28, HTTP-based transports) places a check there. After the user authorizes, the authorization server redirects the browser to the client's callback with an authorization code and `iss`, the issuer identifier. The client validates `iss` against the issuer it recorded before opening the browser, following RFC 9207, and only then sends the token request. A present `iss` is compared by simple string comparison. If `iss` is absent, the client rejects the response when the server's metadata sets `authorization_response_iss_parameter_supported` to `true`, and proceeds when that field is `false` or absent.